**Q: After a session finishes I can load the main conversation, but I'd love to see what the subagents were doing. Does the Claude Agent SDK for TypeScript let me read their side too?**

It does. Version 0.2.89 of the Claude Agent SDK for TypeScript added two functions, `listSubagents()` and `getSubagentMessages()`, for retrieving subagent conversation history from sessions. As the names indicate, one lists the subagents and the other fetches a subagent's messages.

That release also extended `getSessionMessages()`, the function that returns session history, with an `includeSystemMessages` option. Use it when you want system messages included in the history you load. For a fuller review of a session, combine the subagent functions with `getSessionMessages()` and that option.